# Worked example: forking a brainstorm with the Claude Agent SDK (Python)

A user asked an agent for names for a git worktree CLI tool and now wants a second round without altering the first conversation. The app runs `claude-agent-sdk` v0.1.51 or later, holds the session's ID in `source`, and has the project directory in `DEMO_DIR`.

First the app confirms which session it has. `get_session_info()` returns `session_id`, `summary`, `first_prompt`, `created_at` in milliseconds and `file_size` in bytes.

```python
from datetime import datetime
from claude_agent_sdk import (ClaudeAgentOptions, ResultMessage, fork_session,
                              get_session_info, get_session_messages, query)

info = get_session_info(source, directory=DEMO_DIR)
print(info.first_prompt, datetime.fromtimestamp(info.created_at / 1000), info.file_size)
```

Next comes the fork. `fork_session()` duplicates the transcript into a new file, remaps the message IDs, and leaves `source` as it was.

```python
fork = fork_session(source, directory=DEMO_DIR, title="Worktree CLI names (round 2)")
```

The app then shows the copied history. Every `SessionMessage` has a `uuid`, a `type` of "user" or "assistant", and a `message` dict with `role` and `content` as in the Anthropic Messages API. Text comes from the text blocks in `content`, and some messages yield an empty string.

```python
for m in get_session_messages(fork.session_id, directory=DEMO_DIR):
    text_parts = [b.get("text", "") for b in m.message.get("content", [])
                  if isinstance(b, dict) and b.get("type") == "text"]
    print(m.type, m.uuid, " ".join(text_parts).strip())
```

So far the agent has not run, and the fork is only a file. Resuming it with `query()` makes it a live conversation.

```python
opts = ClaudeAgentOptions(model="claude-haiku-5-5", cwd=DEMO_DIR, max_turns=1,
                          allowed_tools=[], setting_sources=[],
                          permission_mode="default", resume=fork.session_id)

async for msg in query(prompt="Give me three more names, but punnier.", options=opts):
    if isinstance(msg, ResultMessage):
        print(msg.result)
```